# Design note: identity under one Claude parent organization

With centralized management, a beta available on Claude Enterprise plans, identity is configured once at admin.claude.com for all of a company's Claude organizations. The company is the parent organization and each individual organization under it is a child. Settings that used to be reached through a child's admin settings are handled by parent owners and admins.

## Where the pieces sit

- **Single sign-on (SSO) and Require SSO** govern sign-in to Claude and Console for verified domains. They are managed on the Identity providers and Domains pages, and Require SSO is a per-domain setting.
- **Directory sync (SCIM)** provisions users and groups from the identity provider and is found on Identity providers.
- **Domain verification** confirms the email domains that users sign in with, on Domains.
- **Connector domain restriction**, also on Domains, limits connectors on those domains to accounts in the enterprise.

## Routing domains to providers

A parent can connect several identity providers, each being an SSO and SCIM configuration, and route every domain to one or more of them. Two layouts follow. A company with a separate domain per division can send each domain to its own provider. A company whose staff share a domain but authenticate through different providers can use *split domains*, which route one domain to more than one provider for sign-in and let admins choose who sees each provider when signing in.

## Group visibility

Synced directory groups appear on the Groups page next to hand-made groups. They can't yet be scoped to particular children, because group availability, which will set which child organizations can see and use each group, isn't available. An admin of any Enterprise child organization currently sees all groups under the parent.